Procurement at an e-learning company has a private offer from Anthropic in hand. The engineer moving the company's quiz generator off its direct Anthropic organization is unsure where the offer gets entered and whether to accept it before or after subscribing.

She doesn't need to look the offer up herself. During sign-up for Claude Platform on AWS, the AWS Console looks up the organization's private offer from Anthropic and prompts her to accept it in AWS Marketplace.

Sequence matters for a move from an existing Anthropic organization. Sign-up through the AWS Console, which creates the new organization, should be complete before the offer is accepted. Discounts run from acceptance and are never applied retroactively, so any quiz-generation traffic sent through the new organization before acceptance is billed without the discount.